**Questions and answers: where Claude's tool and model spans appear**

These answers assume the Claude SDK's OpenTelemetry spans are on and a Console telemetry destination receives the Claude API's own spans. Both are in beta.

*Why does `web_search` have a different span name from my `get_weather` tool?*
They run in different places. A server-side tool runs inside the API and is reported as `anthropic.tool_use <name>` under the request's SERVER span. A tool that the SDK's tool runner executes in your process is an SDK INTERNAL span, `anthropic.custom_tool_use <name>`, whose parent is `anthropic.messages.tool_runner`.

*What is the path from my span to a model run?*
There are four steps down. Your span holds `anthropic.messages.tool_runner` (INTERNAL, SDK), which holds `anthropic.messages.create` (CLIENT, SDK), which holds `anthropic.messages.create` (SERVER, API), which holds `anthropic.model_request` (INTERNAL, API). Server-tool spans are siblings of the model-request spans.

*Several of those spans show token usage. Can I add them up?*
No. The CLIENT span, its SERVER child and the `anthropic.model_request` spans below repeat the same usage for a Messages API request. Choose one level, either SERVER spans or their model-request children, and leave the CLIENT span out of that sum. Add `anthropic.compaction` spans when a trace has them.

*One of our scripts calls the API without sending `traceparent`. Is it invisible?*
It is not. A destination covers every client in its workspace scope, SDK or not, and a request lacking the header still gets API spans. With no parent to attach to, they land in a new trace.